Benchmark scores and hands-on feel can point in different directions when a new model is under test, and both count. Anthropic made this observation in its February 9, 2026 article on pre-launch testing, naming them as the two signals that customer teams track. The methods varied across Harvey, bolt.new, Shopify and Lovable, yet each began the same way with Claude Opus 4.6, by giving it their hardest problems before anything else.